**I wrote my own retry logic for refused Claude requests. Do I get fallback credit automatically?**

Not with a hand-written retry. To redeem the credit, send the token from the refusal along with your retry. Server-side fallback and client-side fallback are the routes that apply it for you.

The credit matters when the refused conversation used prompt caching. Caches belong to a single model, so a retry on a different Claude model writes the conversation into that model's cache. Fallback credit changes the billing for the portion that was already cached, charging it at the cache read price instead. Have your retry code carry the token over from the refused response.